**Q: Which search tools does Claude get from the DeepIP connector? Exact names, please.**

The DeepIP connector for Claude lists seven search tools:

- searchAssignees
- searchCaseLaw
- searchGermanCaseLaw
- searchNpl
- searchPtabDecisions
- searchStandards
- standaloneSearch

Six of the names begin with "search," and standaloneSearch is the exception to that pattern. The DeepIP listing in the Claude marketplace describes the searchable material as patents and assignees, USPTO PTAB decisions, standards documents, non-patent literature, and case law, including German federal case law. The seven search tools belong to a set of 17, and the remaining ten are retrieval and lookup tools such as getPatentDetails. DeepIP states that every tool on the connector is read-only retrieval.